A furniture maker added its new private root to the connection between Claude and its order-configurator tools. Following company habit, the engineer then created a subordinate signer beneath the root and used the subordinate to issue the certificate for the server.

The extra layer breaks the issuer rule of an MCP tunnel in Claude Enterprise. A server certificate that you issue must be signed directly by a certificate authority (CA) that is active on the tunnel. Active means that the CA has been added to the tunnel and is neither revoked nor expired. Here the root is active, but it didn't sign the server certificate directly.

The engineer should issue the server certificate straight from the root that was added, and confirm that the server certificate is within its own validity period, which is a separate requirement.